`ANTHROPIC_CUSTOM_HEADERS` is the environment variable that makes Claude Code send extra headers to an LLM gateway, the proxy an organization runs between Claude Code and the model provider. Its value holds one `Name: Value` pair per line. It serves gateways that route or tag requests using a header in addition to the credential, such as a tenant identifier or a routing key. These commands add a routing header named `X-Org-Route`.

Bash or Zsh:

```bash
export ANTHROPIC_CUSTOM_HEADERS="X-Org-Route: prod"
```

PowerShell:

```powershell
$env:ANTHROPIC_CUSTOM_HEADERS = "X-Org-Route: prod"
```